**How do I archive a Claude Workspace on Google Cloud (Anthropic managed)?**

*Our Claude setup is the Anthropic-managed one on Google Cloud. I've got gcloud installed, but I'm not sure of the URL or how to authenticate when archiving a Workspace.*

For Google Cloud (Anthropic managed), send the Archive Workspace request to `claude.googleapis.com` and use a gcloud application-default access token as the bearer token:

```bash
curl https://claude.googleapis.com/v1/projects/$ANTHROPIC_GOOGLE_CLOUD_PROJECT/locations/global/claudeOrganization/invoke/v1/organizations/workspaces/$WORKSPACE_ID/archive \
    -X POST \
    -H 'Content-Length: 0' \
    -H 'anthropic-version: 2026-10-21' \
    -H "Authorization: Bearer $(gcloud auth application-default print-access-token)"
```

Set `$ANTHROPIC_GOOGLE_CLOUD_PROJECT` to your project and `$WORKSPACE_ID` to the Workspace to archive. The URL puts the project, `locations/global` and `claudeOrganization/invoke` ahead of the usual `/v1/organizations/workspaces/$WORKSPACE_ID/archive` path. The POST is empty, hence `Content-Length: 0`.